A research software engineer at a national lab is wiring sign-in for a Model Context Protocol (MCP) server that fronts simulation tools. He has questions about which permissions to request and how to handle tokens, and since the server is scientific, he plans to ask the MCP Scientific Computing Interest Group.

Those questions go to a different group. Authorization and identity mechanics, which include OAuth flows, scopes and token handling, are out of scope for the Scientific Computing Interest Group. They belong to the MCP Authorization IG (Interest Group), even though his server serves scientists. He can take the sign-in and token discussion to the Authorization IG, and keep the Scientific Computing Interest Group for topics it does cover, such as how his long-running simulations map onto MCP's tasks architecture.